A developer at a travel agency wants each draft itinerary checked by a second opinion, with the back-and-forth visible to the customer. Anthropic's road trip planner quickstart shows this on Claude Managed Agents. Its planner agent is a `multiagent` coordinator, configured in `agents/roadtrip-planner.md`, with one roster entry: a reviewer agent running Opus.

When the planner drafts an itinerary, it spawns the reviewer as a session thread in the same session, messages it the draft and waits for the critique. The exchange consists of ordinary session events: `session.thread_created`, `agent.thread_message_sent` for the draft going out, and `agent.thread_message_received` for the critique coming back. They arrive on the same stream that the chat already renders, so a user can watch the two agents talk to each other.